The Ontra MCP Server, listed in the Claude marketplace as the Ontra plugin, lets users put questions to their Ontra data from Claude and other AI tools. Its listing names the subjects those questions can cover: legal entities, ownership structures, funds, people, agreements, tax classifications and jurisdictions. The list ends with "and more", so these seven subjects are not presented as the complete set.